**Who makes cloudflared, and what's its job in a Claude Platform MCP tunnel? I figured Anthropic wrote everything in the stack.**

Cloudflare makes it. cloudflared is Cloudflare's open-source tunnel connector, while the other container in the tunnel stack, the proxy, is Anthropic's.

In MCP tunnels (research preview), cloudflared does two things. It initiates the outbound-only connections from your network to the tunnel edge, the Cloudflare servers that the tunnel runs over. It then carries encrypted traffic between that edge and the proxy.

When you come across "the outbound connector" or "the tunnel connector", those phrases mean cloudflared. It has no relation to a Managed Agent.